# Edge-Case Notes: A Python Join Between Claude Platform Usage Rows and Workspace Names

An internal report labels Claude API usage rows with workspace names. Most edge cases involve the default workspace, the one that every Claude Platform organization has. This Python function normalizes the join key:

```python
def workspace_key(row, default_workspace_id):
    workspace_id = row["workspace_id"]
    return default_workspace_id if workspace_id is None else workspace_id
```

**Case 1: a legacy row.** Legacy Usage and Cost API reports show `null` as the default workspace's `workspace_id`, which Python reads as `None`. The function substitutes the real ID.

**Case 2: an analytics record.** The Usage and Cost Analytics API already reports the default workspace under its `wrkspc_` ID, so no substitution is needed.

**Case 3: the lookup table lacks the ID.** List Workspaces omits the default workspace unless the call passes `include_default=true`. Without that parameter, the normalized key matches nothing. Get Workspace and Update Workspace both accept the ID directly.

**Case 4: finding `default_workspace_id`.** API responses carry it in the `anthropic-workspace-id` response header, and a Developer API key scoped to the default workspace holds it in its `scope` field.

**Case 5: assuming one key means one workspace.** That holds for a workspace-scoped key, which can reach only its own workspace's resources. A key scoped to the organization chooses the workspace through a workspace ID header sent with each Claude API request, so its traffic can span several workspaces.

**Case 6: the default workspace changes or vanishes.** This case needs no handling. The default workspace can't be archived, deleted, or renamed, and Update Workspace rejects a new name for it. If the report also tracks headroom against the organization's workspace maximum, leave the default workspace out, because it doesn't count.